Turning off BYOS (Bring Your Own Storage), the Zoom Video SDK feature that saves cloud recordings directly to your Amazon S3 bucket, deletes the recording metadata from the Recordings page. Deleting a BYOS storage location has the same effect. In both cases the recording files in the S3 bucket are unaffected. The BYOS guide in the partner-built Zoom plugin of Anthropic's knowledge-work-plugins repository warns that both actions remove the metadata permanently, and that re-adding the same storage location won't restore playback in the Zoom portal.